**Briefing for administrators: governing Claude Code across an organization**

*Why administrators are involved early.* Anthropic's guide "Scaling agentic coding across your organization," in the chapter "Security first: protecting your codebase," treats security as foundational to successful adoption. Where traditional development saves security reviews for the end, the guide says agentic tools need security-by-design thinking from day one.

*The control available.* Claude Code lets admins push configurations and permitted MCP tools out to all users through enterprise managed policy settings. These settings take precedence over both user settings and project settings. In the guide's words, this centralized approach turns Claude Code "from a powerful but potentially inconsistent individual tool into a governed, enterprise-ready development platform."

*Why MCP tools need attention.* MCP, the Model Context Protocol, is an open standard released by Anthropic that standardizes the connection between AI models and external data sources and tools. An MCP server integrated with Claude Code adds context and functionality to the software development environment. The guide warns that the agentic coding ecosystem moves fast and that not every MCP server integration meets enterprise security standards.

*What to offer developers.* Anthropic recommends a curated integration marketplace, an internal "app store" containing only pre-approved MCP servers. Three things should accompany each tool:

- its security assessment
- its approved use cases
- implementation guidelines

The stated purpose is to prevent shadow IT adoption while leaving room for innovation.